Genspark's AI Workspace was on version 3.0, its most recent release, at the time of Anthropic's Genspark customer story, and version 4.0 was already in planning. The company had been shipping major versions on a roughly two-month cadence. It did so with a team of roughly 50 engineers. Genspark's workspace turns one prompt into slides, spreadsheets, documents, design posters or websites.